**`advisor` before the planner**

`advisor`, the beta tool (type `advisor_20260301`) that lets a Claude executor model consult a higher-intelligence model, should be called ahead of any planner-like tool the agent also exposes, such as a todo list tool. Prompting for that order makes the advisor's plan funnel into the planner. Anthropic's suggested system prompt reinforces calling early, but it does not know which planner tools an agent has. The developer adds a funnel-in sentence that points at those specific tools.